`rbac_role_assigned` is an activity type returned by the Claude Compliance API at `GET /v1/compliance/activities`. It records that an admin assigned an RBAC (role-based access control) custom role to a principal, meaning the recipient of the role. Three string fields describe the assignment: `role_id`, `principal_id` and `principal_type`. The `principal_id` value is the principal's tagged ID, and `principal_type` is `account`, `group`, or `service_account`.